**Our service runs on the old community Rust crate for Claude, and we have no time to migrate this quarter. Are we stuck now that Anthropic took over the name?**

No, you can stay where you are. The community-built `anthropic` Rust SDK, which covers versions 0.0.9 and below, is now archived, but projects can keep using it by specifying this dependency:

```toml
anthropic = "0.0.9"
```

Versions from 0.1.0 on are the Anthropic SDK for Rust, which Anthropic develops and maintains and which has a different API from 0.0.x. When you do find time to migrate, plan for code changes, and note that the Anthropic-maintained SDK is currently a public beta in which breaking changes may still occur.